A reviewer at a board-game rules app stops on one line of a pull request. To decide which GitHub Actions jobs may reach Claude without a stored key, the author compares the start of the token's subject string with the repository name.

In a workload identity federation rule, created through the Claude Platform Admin API with an `org:admin` OAuth token, that approach is `subject_prefix`. It suits GitHub poorly, because GitHub writes the subject (`sub`) in several formats. The `match` argument of `client.beta.organization.federation.rules.create` in Python should use `claims`:

```python
match={"audience": "https://api.anthropic.com",
       "claims": {"repository_id": "<repo-id>", "repository_owner_id": "<owner-id>",
                  "ref": "refs/heads/main", "event_name": "push"}}
```

The two IDs come from `gh api repos/OWNER/REPO --jq '.id, .owner.id'`. Claim values are strings, so the IDs go in quotes. The workflow must request `https://api.anthropic.com` as its audience. Since any job started by a push to main matches these claims, the main branch needs protection.